To confirm that the credit was applied after a refused Claude request was retried on a fallback model, look at the usage data of a non-streaming response. This check applies to client-side fallback, the beta Claude Platform SDK middleware that handles such retries using the developer's list of models. The exact field to read within the usage data is `usage.fallback_credit`.